Priya inherits an engagement from a colleague going on leave. She needs to know who the other side is, what was decided last month and where earlier drafts might be. The colleague ran the engagement as a matter workspace in the ai-governance-legal plugin, from Anthropic's claude-for-legal repository, so each answer has a set place in the matter's folder, which is named by its slug (short name).

```
<slug>/
├── matter.md
├── history.md
├── notes.md
└── outputs/
```

`matter.md` records the client, counterparty, matter type, key facts and overrides, which are departures from the practice playbook for this matter only. For last month's decisions she opens `history.md`, a dated log of events, decisions, drafts and reviews. Free-form working notes go in `notes.md`. The `outputs/` subfolder holds skill outputs for the matter, and because it is optional it may be absent.